A research lead finds that her automated grader passes lessons that the experienced teachers on her panel would fail, and she asks how to bring the two closer. The evals README in the GitHub repository anthropics/k12-teacher-skills, whose rubrics are designed for an LLM acting as judge, offers two suggestions.

The first is optional: she may want to create individual LLM judges, with prompts that give more detailed instructions for each rubric criterion. The second concerns calibration, which the README calls an important aspect of using the criteria effectively over time. She can calibrate by modifying the `What pass requires` field, the CSV column that states each criterion's scoreable pass condition, or by tuning the prompt for her judges. For this work the README suggests a simple loop of partnering with education practitioners or researchers.